A veterinary clinic's appointment-reminder service drafts its text messages through the Claude API, and a contractor wiring up a second environment asks which string belongs in the model field so that both environments keep using Claude Opus 4.5. Two names reach that model on the Claude API. The first is the dated model ID, `claude-opus-4-5-20251101`. The second is the alias, `claude-opus-4-5`, which leaves the date off. A request may carry either one.

The contractor should also learn how long the setting will last. Claude Opus 4.5 is deprecated and retires on January 22, 2027. Both strings point to that same deprecated model, so a clinic that expects to send reminders after that date has to move to a different model first.